A two-person startup runs everything on a single hostname. Its founder, Owen, serves the product API from `api.example.com` and issues OAuth 2.0 tokens at `https://api.example.com/token`. He wants Claude in Slack to fetch a token there and then call the API.

Claude Tag's authorization server connection supports this flow, with a condition on where the token endpoint sits. One of two things must be true:

- The token endpoint is on a different host from the APIs Claude will call with the returned token, for example `auth.example.com` for tokens and `api.example.com` for the APIs.
- The endpoint's address has a folder of its own, like `/oauth2` in `https://auth.example.com/oauth2/token`.

Owen's current layout meets neither. He can move token issuing to a separate host, or keep one host and place the endpoint in a dedicated folder, such as `https://api.example.com/oauth2/token`.